`CodingAgent` and `VerificationAgent` are the paired classes in the example verification code of Anthropic's article "Building multi-agent systems: When and how to use them" (January 23, 2026). The first implements a feature using `read_file`, `write_file` and `list_directory`. The second checks it using `run_tests`, `execute_code` and `read_file`, under a prompt that demands `pytest --verbose` and allows PASSED only if all tests pass. The function `implement_with_verification` loops over both, with `max_attempts` defaulting to 3. It appends the verifier's issues to the requirements after each failure and raises an exception when attempts run out.

```python
from anthropic import Anthropic

client = Anthropic()

class CodingAgent:
    def implement_feature(self, requirements: str) -> dict:
        """Main agent implements the feature"""
        messages = [
            {"role": "user", "content": f"Implement: {requirements}"}
        ]
        response = client.messages.create(
            model="claude-sonnet-5-5",
            max_tokens=4096,
            messages=messages,
            tools=[read_file, write_file, list_directory]
        )
        return {
            "code": response.content,
            "files_changed": extract_files(response)
        }

class VerificationAgent:
    def verify_implementation(self, requirements: str, files_changed: list) -> dict:
        """Separate agent verifies the work"""
        messages = [
            {"role": "user", "content": f"""
Requirements: {requirements}
Files changed: {files_changed}

Run the test suite and verify:
1. All existing tests pass
2. New functionality works as specified
3. No obvious errors or security issues

You MUST run the complete test suite before marking as passed.
Do not mark as passing after only running a few tests.
Run: pytest --verbose
Only mark as PASSED if ALL tests pass with no failures.
"""}
        ]
        response = client.messages.create(
            model="claude-sonnet-5-5",
            max_tokens=4096,
            messages=messages,
            tools=[run_tests, execute_code, read_file]
        )
        return {
            "passed": extract_pass_fail(response),
            "issues": extract_issues(response)
        }

def implement_with_verification(requirements: str, max_attempts: int = 3):
    for attempt in range(max_attempts):
        result = CodingAgent().implement_feature(requirements)
        verification = VerificationAgent().verify_implementation(
            requirements,
            result['files_changed']
        )

        if verification['passed']:
            return result

        requirements += f"\n\nPrevious attempt failed: {verification['issues']}"

    raise Exception(f"Failed verification after {max_attempts} attempts")
```